**Automatic serialization in the MCP Python SDK**

The Model Context Protocol (MCP) Python SDK automatically serializes whatever a resource function returns. A resource function is one decorated with `@mcp.resource()` to expose data to clients. It does not have to convert its result to a JSON string manually. The function below declares `application/json` and returns an ordinary Python list built from the keys of `docs`, the server's stored documents:

```python
@mcp.resource(
    "docs://documents",
    mime_type="application/json"
)
def list_docs() -> list[str]:
    return list(docs.keys())
```